Four older prompts in a tabletop-RPG encounter builder were each tuned on a different model: Claude Opus 4.6, Opus 4.7, Opus 4.8 and Sonnet 4.6. The developer wants to rerun each on its original model through Google Cloud and guesses that everything in the 4.x line needs a date appended, as Claude Opus 4.5 does.

On Claude Models on Google Cloud (Google managed), these four use undated Agent Platform model IDs:

```python
MODELS = {
    "Claude Opus 4.8": "claude-opus-4-8",
    "Claude Opus 4.7": "claude-opus-4-7",
    "Claude Opus 4.6": "claude-opus-4-6",
    "Claude Sonnet 4.6": "claude-sonnet-4-6",
}
```

Each string goes into the `model` argument of `client.messages.create` on a Python `AnthropicVertex` client, and the SDK moves it into the endpoint URL. The dated form he remembered, `claude-opus-4-5@20251101`, belongs to the deprecated Claude Opus 4.5. Available models differ by region, which Model Garden shows.